The memory tool is a Claude API tool that enables Claude to store information and consult it across conversations. Anthropic launched it in beta on September 29, 2025. Its status changed on February 17, 2026, and from that date the memory tool no longer requires a beta header.